Outbound web identity federation starts switched off in an AWS account, and it applies at the account level. The STS path of Workload Identity Federation (WIF) for the Claude API depends on it: while the flag stays off, calls to AWS STS `GetWebIdentityToken` fail with `OutboundWebIdentityFederationDisabledException`. To turn it on in the AWS console, open **IAM**, select **Account settings**, and enable **Outbound web identity federation**.